**Q: I keep my Claude Code prompts as short as possible to save space, like "fix the signup bug." That's the efficient way, right?**

It tends to work the other way. A vague prompt looks smaller, but it costs more context in the long run. Context is Claude's finite working memory in Claude Code, and every file Claude reads and every command it runs takes up part of it. Without clear instructions, Claude has to explore more of your codebase and do its own reasoning, which uses far more space than a detailed prompt would.

Be specific instead. For the signup bug, say which file you suspect, what goes wrong and what should happen.